**What to check before filing a Claude connector issue**

Before opening an issue with Anthropic about an MCP (Model Context Protocol) server that fails as a Claude connector, rule out the causes on your side in the sequence a connection hits them. Start with public DNS resolution and public reachability. Then confirm there is no redirect to a different host and no web application firewall (WAF) block. Next, verify the OAuth discovery metadata and the cross-host hint for an authorization server on another host. Finish by collecting the failure's reference ID. These seven steps make up the connector diagnostic checklist.